**Claude for Outlook: purpose, availability, and everyday mail**

Claude for Outlook is an add-in, a component installed inside Microsoft Outlook, that puts Claude into a person's inbox and calendar. Anthropic built it for professionals whose work runs through email. Three typical users are an associate in private equity or investment banking who manages deal flow, an in-house legal team that negotiates with counterparties, and a consultant who follows several client threads at once.

There are two routes to access. With a Claude account, the add-in is generally available on the Pro, Max, Team, and Enterprise plans, while the Free plan does not include it. It is also generally available to people who connect through a third-party platform, and on that route no Claude account is needed.

Triage is one of its core mail tasks. Claude goes through the unread inbox and divides it into three groups: messages that need the user, messages that Claude can handle, and noise. This work has a boundary. Claude for Outlook searches, triages, and moves mail in the user's own mailbox only, since neither shared mailboxes nor mailboxes opened as a delegate are supported. An assistant who opens an executive's mailbox as a delegate therefore cannot have Claude triage that mailbox.

Drafting is another. Claude for Outlook writes replies, reply-alls, and forwards, and each draft lands in Outlook's compose pane unsent. The drafts can be written in the user's own voice, on the condition that the user lets Claude learn that voice.